# Worked example: picking up a Claude Desktop SSH task the next morning

Priya starts a long refactor in a Claude Desktop SSH session, where Claude Code runs on a remote machine named `build-box`. Her laptop goes to sleep for the night.

**Reconnecting.** In the morning Desktop shows `Can’t reach build-box, and automatic retries have stopped.` This message can follow sleep or a network loss. She selects **Retry** and the connection returns. Had it failed, her next check would have been whether `ssh` to `build-box` also fails in a terminal.

**Finding out why the task stopped.** The session reads `Claude Code on build-box stopped when its sign-in ended`. While Desktop is disconnected, Claude Code's sign-in on the remote machine can expire. The task then either waits for Desktop to reconnect or stops with that message. Another cause of a stalled task is that Claude needs an approval or an answer from the user.

**Continuing.** With the session open, she selects **Try again**. Sending a message in the task's conversation would also have continued it.

**A terminal route and its hazard.** Priya could instead have logged in to `build-box` and continued the conversation from a terminal. Running `claude --resume` for a conversation whose Claude Code process is still running makes two processes write to the same conversation, so that command is off limits while the process is alive. When she can't be sure, she adds a flag:

```bash
claude --resume --fork-session
```

`--fork-session` continues in a copy of the conversation. It separates only the conversation: if the original process is running, both processes still work on the same project files.